"Is a refresh timer worth building?" asks the developer of a veterinary clinic's front-desk assistant on Claude Sonnet 5. Receptionists are interrupted on a few turns on quiet days and on many more on Saturdays, and the cached clinic handbook expires while they are away.

The timer would send keep-alive requests: calls with `max_tokens: 1` that refresh the Claude API's 5-minute prompt cache. Anthropic compared them with the 1-hour cache duration on Claude Sonnet 5 on August 23, 2026. They cost 7.7% less with 5% of turns paused, about the same with 10% paused, and more when a pause of 6 minutes or more came before every turn.

The saving appeared at only one of those pause rates, and the clinic's rate moves around. On Claude Sonnet 5 the setting to use is the 1-hour duration, so the timer can be skipped.